**We're on a seat-based Enterprise plan and I see no spend reports in Analytics. Is something broken?**

Probably not. On a seat-based Claude Enterprise plan, spend reports appear only if the organization has enabled usage credits. Even then, the data covers overage spend only and leaves out usage within seat-based allotments.

Spend lives in the "How much is Claude costing?" section of the Analytics Overview page. It shows usage limits, spend concentration, total spend and spend by model. The total spend graph plots both your actual spend and list price. Total spend and spend by model can each be viewed month-to-date, quarter-to-date, year-to-date or over 1 year. Your role matters too: Enterprise Admins can view all analytics except Spend.